**Q: I enabled dynamic workflows on my agent this morning. Will the session I created yesterday pick that up?**

It won't. In Claude Managed Agents (beta), a session copies the agent's `workflows` setting when the session is created. That setting controls dynamic workflows, where the agent writes a program that runs many agents in the background. Changing the agent later doesn't change an existing session, and this holds in both directions: disabling `workflows` also leaves older sessions as they were.

To use the updated setting, create a new session with the agent. In the Python SDK:

```python
session = client.beta.sessions.create(
    agent=agent.id,
    environment_id=environment.id,
)
```

Dynamic workflows need the `multiagent_20261001` type, which is not available on Amazon Bedrock.